**I've never handled an OAuth callback without a website. Where does the browser go after someone approves Sign in with Claude for my command-line tool?**

It goes to your redirect URI, the address that receives the one-time code. With Sign in with Claude (in beta), a CLI or desktop app can use a local redirect URI, so the callback arrives on the device that started the sign-in.

If someone runs your CLI over SSH, have them forward the local redirect URI's port so that the callback reaches the tool. Don't offer a copy-and-paste workaround for that or any other case. Nobody may be allowed to paste the callback's URL, or a code taken from the callback, into your app.